Claude keeps telling Priya that her Slack workspace hasn't granted a certain permission. She's the workspace admin at a marketing agency, so she opens Slack's **Manage apps** page, finds that very permission listed under the Claude app, and concludes that Claude must be mistaken.

The list doesn't prove what she thinks it does. **Manage apps** shows the permissions the Claude app requests, not the ones the workspace has granted, so a missing permission can appear there while still unapproved. For Claude Tag, the grant happens on Slack's consent screen. Priya reaches it by opening Claude for Slack at `claude.com/claude-for-slack` and clicking **Add to Slack**, without uninstalling first, then approving the screen. Running `@Claude connect` afterward is the real test: a pairing code in the reply shows the reinstall worked.